**Q: I'm new to the Claude for Financial Advisors plugin and trying to follow what the research subagent hands back during /pre-meeting. Where does each part end up?**

Each research read, done by the `claude-for-financial-advisors:research-read` subagent, returns Entries and Sources. The Entries become the research block of the meeting prep doc. The Sources lines go in the Data Note, the doc's provenance section, under its "Sources and as-of" line, with one line per research piece and the text left as the subagent wrote it. The read also carries `notes`, which are meant for Claude as it assembles the document. The pre-meeting skill keeps those `notes` out of the prep doc.